**Project diary: an agent from scaffold to audit**

*Notes from a developer building a ticket-triage agent on Claude Managed Agents (beta), working in Claude Code with its bundled `claude-api` skill.*

**Monday.** Started from an empty Go project and ran:

```text
/claude-api managed-agents-onboard
```

The skill interviewed me. It laid out the mental model of Agent configs and Sessions, templated an agent config, configured environments and tools, and set up the session loop. I ended the day with runnable Go code.

**Tuesday.** My original sketch created a fresh agent for each ticket and passed the system prompt when the run began. The interview had already ruled that out. The flow Agent (once) → Session (every run) is mandatory. `model`, `system`, and `tools` are set on the agent and never on a session, so I create the triage agent one time, keep its ID, and start a session per run that references it.

**Wednesday.** Wanted to see how the settings hold up against "Secure your Managed Agents deployment". The check needs a current Claude Code, so `claude update` came first, along with `ant` CLI setup for the agent's workspace. Then I typed `/claude-api managed-agents-secure` and forgot to append the agent's ID. The skill asked for it.

**Thursday.** Went through the report. My agent was exactly as I had left it, because the check changes nothing. The report had three kinds of content: settings to change, each paired with its recommended value; questions that only I could answer; and a statement of what the skill had not read.